**Moving my Foundry streaming code to async Python. Same `with` and `for` as before?**

Both keywords gain `async`, and the client class changes. With the Anthropic Python SDK, streaming asynchronously from Foundry means using `AsyncAnthropicFoundry`, opening the stream with `async with client.messages.stream(...)`, and reading it with `async for` over `stream.text_stream`:

```python
import asyncio
from anthropic import AsyncAnthropicFoundry

async def main():
    client = AsyncAnthropicFoundry(
        api_key="...",
        resource="my-resource",
    )

    async with client.messages.stream(
        model="claude-sonnet-5-6",
        max_tokens=1024,
        messages=[{"role": "user", "content": "Write a haiku about programming"}],
    ) as stream:
        async for text in stream.text_stream:
            print(text, end="", flush=True)

asyncio.run(main())
```

The `model`, `max_tokens` and `messages` arguments match those in the synchronous `AnthropicFoundry` version, and each piece of text is printed as the loop receives it.